**Q: A friend told me Claude never sees my bank password when I link an account. Is she right?**

She is. With Personal Finance in Claude, Claude doesn't ask for your bank password and doesn't see it. The connection runs through Plaid, a service that connects apps to banks.

An account is connected only once you sign in to your bank yourself through Plaid. Two things happen at that step: you agree to Plaid's terms, and you approve Claude's read-only access. Until you complete that sign-in, the account isn't linked. Read-only means that Personal Finance can use the account's information to answer your questions but can't move, manage, or invest your money.